Reducing bias calls for different protocol text depending on the design. A randomized trial describes its randomization method and code security, a blinded trial describes blinding and unblinding, and an open-label trial justifies its design. Those three conditional branches sit inside a part with a 50-line target, Section 6.4, "Measures to Minimize Bias: Randomization and Blinding", of protocols written with Anthropic's clinical-trial-protocol skill in the anthropics/healthcare repository.